The Claude for Financial Advisors plugin's rules for CAISey, the assistant of CAIS, say where a read's later questions belong. A read is a query sent through the `ask_caisey` tool, and it opens its own thread. Everything else it asks, namely the reply that names a household and the one follow-up, goes in that same thread with the `session_id` returned by the opening answer. Claude makes one call at a time on a thread and sends each only after the last has answered.